A dedicated certificate authority (CA), meaning one used for the tunnel alone, is required by both own-certificate options of a Claude Enterprise MCP tunnel, for separate reasons. "Your own CA" puts the CA key where readers of the namespace's Secrets (Kubernetes) or `data/` (Docker Compose) can read it, so the company CA stays out. "Your own server certificate" has another risk: anyone who holds a connect token can impersonate your proxy if they can get a certificate for your tunnel domain from your CA.